With a demo two days away, a freelance developer needs the quickest way to slice a client's mixed pile of memos, notes and manuals into pieces for a lookup-and-answer prototype.

Size-based chunking is the most straightforward fit. In a RAG (Retrieval Augmented Generation) pipeline, it divides a document into chunks of roughly equal character or word count. The Claude Academy course "Claude with Amazon Bedrock" describes it as easy to implement and reliable across different document types.

He should expect three downsides. Words get cut off mid-sentence, chunks lose important context from the surrounding text, and related content can be split across multiple chunks. In the course's example, a 325-character document becomes 3 chunks of about 108 characters, with "signific" ending one chunk and "ant" starting the next. Adding overlap between neighboring chunks addresses the context problem.